A language-learning site gives each student a daily allowance for its current-events tutor, measured in tokens. The code subtracts from the allowance the instant a reply begins, using the first number it sees, and students who ask about today's news seem to get far more than intended.

A streamed Messages API response can report `usage` twice: in `message_start` at the beginning and in the final `message_delta` near the end. With the web search tool, the two may disagree. In Anthropic's example on `claude-opus-5-6`, `input_tokens` is 2679 in `message_start` and 10682 in the closing `message_delta`. The opening figure can therefore sit well below the one reported at the finish.

The site should delay the deduction until the final `message_delta` arrives and read `usage.input_tokens` from there. That event also lists `output_tokens`, which is 510 in the same example against 3 at the start.